How do you list everything in a Claude API response that isn't a documented property? The Anthropic Python SDK is typed for the documented API, but undocumented values stay reachable as extra fields on the Pydantic model that it returns. If you already know a property's name, plain attribute access works, in the style of `response.unknown_prop`. For the complete set in dict form, read `response.model_extra`.

```python
response = client.messages.create(
    model="claude-opus-5-6",
    max_tokens=1024,
    messages=[{"role": "user", "content": "Hello, Claude"}],
)

extras = response.model_extra
print(extras)
```